**Fast sanity tests for a Zoom Component View embed?**

Run the three quick probes from the Zoom plugin's Meeting SDK Web Component View runbook (Anthropic's `knowledge-work-plugins` repository). Check that init/auth, the SDK's initialization and authentication, succeeds before any join/start attempt. Next, check that the join/start flow completes once on the target platform without stale state. Last, check that the core media controls for audio, video and share respond to the expected events. The probes are step six of the runbook's five-minute preflight, coming after its five confirmation steps and just before its fast decision tree.